The developer of a warehouse inventory tool changes `ANTHROPIC_BASE_URL` on the server, restarts the Java process, and finds that requests to Claude still go to the old address. The launch script turns out to contain a forgotten `-D` flag that sets `anthropic.baseUrl`.

This is how the Anthropic Java SDK resolves the conflict. When the client is built with `AnthropicOkHttpClient.fromEnv()`, it reads both Java system properties and environment variables, and a system property wins over its matching variable:

- `anthropic.apiKey` overrides `ANTHROPIC_API_KEY`.
- `anthropic.authToken` overrides `ANTHROPIC_AUTH_TOKEN`.
- `anthropic.baseUrl` overrides `ANTHROPIC_BASE_URL`.

Removing the stale property from the launch script lets the environment variable take effect. The rule compares only the two members of one pair. Which credential source wins among different kinds of credential is set by the SDK's separate credential precedence.